**Letting Slack threads run faster: what an Owner turns on**

To let members speed up Claude Tag threads in Slack, an organization Owner visits two admin pages. Usage credits get turned on at **Organization settings > Usage**, since the faster and more expensive output is drawn from those credits. The permission itself sits on the Claude Code page: **Organization settings > Claude Code**, at `claude.ai/admin-settings/claude-code`, where the switch under **Capabilities** is named **Fast mode**. Organizations whose billing goes through AWS Marketplace will find that switch locked.